One click on desktop, or a few taps on mobile, is what it takes to add an app that Claude has suggested during a conversation, according to Anthropic. The setup carries over: after the service is linked, every conversation has it available. Anthropic gave this description of installing connectors in the Claude apps on April 23, 2026, when it announced its connectors for everyday life.